A visual artist who codes generative animations wants them to play at a steady pace in a Zoom session, even though some frames take longer to draw than others.

The send loop in the "Send Raw Video" example of the Zoom plugin, in Anthropic's knowledge-work-plugins repository, paces itself for the Zoom Video SDK on Windows. It sets a frame interval of `1000 / fps` milliseconds, times each frame with `std::chrono::steady_clock`, and sleeps only for whatever time is left, and only when that amount is positive. A slow frame therefore adds no sleep. The loop continues while the sending flag is true and the sender is non-null.

```cpp
auto frameInterval = std::chrono::milliseconds(1000 / m_fps);

while (m_sending && m_sender) {
    auto startTime = std::chrono::steady_clock::now();
    // generate and send the frame
    auto elapsed = std::chrono::steady_clock::now() - startTime;
    auto sleepTime = frameInterval - elapsed;
    if (sleepTime.count() > 0) {
        std::this_thread::sleep_for(sleepTime);
    }
}
```